**My company just moved Claude Code onto a gateway and gave me a credential for it. I also have a claude.ai subscription. Will my work usage eat into that?**

It won't. When you connect Claude Code through a gateway (your organization's proxy in front of its model provider) using a gateway credential, your claude.ai subscription is neither used nor charged. The usage is billed to your organization's provider account at API rates. The gateway credential is the condition that matters. If your setup only sets `ANTHROPIC_BASE_URL`, with no gateway credential or company sign-in, a saved claude.ai login remains active, and the subscription's limits and billing apply in that case.